**Is the per-call timeout a number of seconds or milliseconds?**

*I want one Claude request in C# to use another base URL and a 42-second limit. Do I pass 42 or 42000?*

Neither as a bare number: `Timeout` in the Anthropic C# SDK is a `TimeSpan`. Both overrides fit in one `WithOptions` call, whose lambda receives the options and uses a C# `with` expression to build the modified version:

```csharp
var message = await client
    .WithOptions(options =>
        options with
        {
            BaseUrl = "https://example.com",
            Timeout = TimeSpan.FromSeconds(42),
        }
    )
    .Messages.Create(parameters);
```

In this snippet `client` is an `AnthropicClient` and `parameters` is a `MessageCreateParams`. Chaining `.Messages.Create` after `WithOptions` sends the request with the new URL and timeout, and `client` itself keeps its earlier settings.